**Worked example: preparing a board update with the Givebutter app for Claude**

Suppose a staff member at a nonprofit has to prepare figures for a board update, and the organization keeps its fundraising records in Givebutter. The Givebutter app from the Claude marketplace connects that account to Claude, so the work can happen in a conversation, without exporting files, opening dashboards or moving between tabs.

The staff member can begin with the three sample questions that the Givebutter listing suggests:

1. "How much did we raise in our spring appeal?" This asks for the total from one fundraising effort.
2. "Who are our top recurring donors this year?" This draws on the app's ability to find donor records and giving history.
3. "Summarize new donors from last week." This uses its ability to summarize donor and contact records.

For each question, Claude fetches the answer straight from the live Givebutter data. One condition limits what comes back: Claude respects the account permissions that already exist, so it can reach only what the connected account is able to see. If a record is hidden from that account, it is also unavailable to Claude.

Board updates are one of three reporting jobs that the listing names. The same approach pulls numbers for grant reports and for end-of-month reconciliation. The app can also find and summarize donor engagement alongside giving history.